`agent-sdk-verifier-py` is an agent in Anthropic's Agent SDK Development Plugin that verifies Python applications built on the Claude Agent SDK. It checks seven areas: the SDK installation and version; the Python environment setup (`requirements.txt`, `pyproject.toml`); correct SDK usage and patterns; agent initialization and configuration; environment and security (`.env`, API keys); error handling and functionality; and the completeness of the documentation.